**Q: Quick version, please: what results does Anthropic's Stairwell case study highlight?**

Three. With Claude, the cybersecurity company Stairwell processes security data of 40,000+ characters. It analyzes complex security data with minimal prompt engineering, meaning little work goes into crafting the instructions given to the model. And it converts technical security findings into clear, actionable insights for teams of all experience levels. Two of these appear as the case study's headline items: "40,000+ characters processed in security data" and "Minimal prompting required for complex security analysis." The 40,000+ figure is a count of characters. The case study refers to Claude throughout without naming a model version.